**`/doctor` and broken JSON errors in Claude Code 2.1.326**

The `/doctor` command in Claude Code shares its findings as it works, starting with version 2.1.326; earlier it stayed silent until the full report. The same release improved the error shown for a settings file or a `.mcp.json` file that contains broken JSON. That error now gives the line and the column.